`claude-haiku-4-5` selects Claude Haiku 4.5, which has a context window of 200K tokens and produces at most 64K output tokens. Any workload that passes either number is beyond what Claude Haiku 4.5 can handle. The Haiku family has a second current model with higher limits on the Claude API: Claude Haiku 5.5, alias `claude-haiku-5-5`, provides a 1M-token context window and a maximum output of 128K tokens.